Chloe's Go invoice parser has two fragile spots. It works out what went wrong with a failed request by matching words in the error message, and it asks Claude for JSON and then unmarshals the text by hand.

Version 1.38.0 of the Anthropic Go SDK (anthropic-sdk-go), released on 2026-04-23, addressed both. It added a `Type()` method to API errors for identifying the kind of error, so Chloe can call `Type()` on an API error and branch on the result in place of string matching. It also added structured outputs via `Schema any` with auto-parse, where the schema is accepted as Go's `any` type and the output is parsed automatically.

Structured Outputs in the Messages API had been supported since 1.20.0 (2026-01-29), but these two conveniences need 1.38.0 or later.